Kubernetes community membership structures served as the inspiration for how the Model Context Protocol (MCP) project organizes contributor advancement. MCP took that model and adjusted it to fit its own needs and the stage of development it had reached. The result is the contributor ladder established in SEP-2148, titled MCP Contributor Ladder, a Process SEP created on 2026-01-15.